**Hardening a handler that already reads and writes files**

A handler that can carry out Claude's `view`, `str_replace`, `create` and `insert` commands still needs protective code around it. It should validate each file path so that directory traversal can't lead outside the intended folders, save a backup ahead of any change, deal with errors gracefully, and check permissions. Together, these four additions make up the security step in implementing the Claude API text editor tool, which Claude calls by the name `str_replace_based_edit_tool`.